**One analyst runs a heavy Claude Code data job every month and blows past her group's limit in Claude Enterprise. Should I just raise the limit for her whole group?**

Give her a per-member override instead. An override is one member's own spend limit, and it exists for specific exceptions like a heavy monthly data analysis job in Claude Code. Raising the group cap would lift the limit for everyone in the group, including people already well within it, while an override gives room only to the outlier.

Keep an eye on how many you create. An override list that keeps growing signals that those members need a group of their own, with its own cap, rather than a longer list of exceptions.